**Our Owner added blocked labels this morning while I had Claude for Excel open. My guess is that I need to restart the add-in before the block applies. Is that so?**

Yes. After an organization turns on sensitivity label blocking, the Claude Enterprise public beta announced November 18, 2026 that keeps Claude from reading content with chosen Microsoft Purview labels on a best-effort basis, blocking in the add-ins starts once people close and reopen them. The same holds for Claude for Word, PowerPoint, and Outlook. An add-in left open since before the change isn't yet applying the block.